An application that already logs its Claude API token counts can find its cost per task without paying for a new run. Requests belonging to the same task are grouped together, and then regular input, cache write, cache read and output tokens are priced separately, since a different rate applies to each of the four. The data for this free baseline is the set of `usage` objects that the application has logged.